**Handoff memo: what the AWS administrator delivers and what the Claude admin does with it**

Setting up customer-managed encryption keys (CMEK) on Claude Platform on AWS can be split between two people. One creates an AWS KMS key, and the other registers it in the Claude Console. The key ARN is the value that passes between them.

*For the AWS administrator.* Work in the AWS account that hosts the Claude organization, and ask which region the workspace is in, because the key has to be created in that same region. Save the finished key policy as `key-policy.json`, then run this AWS CLI command with the key's region in place of `<REGION>`:

```bash
aws kms create-key \
  --region <REGION> \
  --description "Anthropic CMEK" \
  --key-usage ENCRYPT_DECRYPT \
  --policy file://key-policy.json
```

The output contains `KeyMetadata.Arn`. Send that value on. An alias such as `anthropic-cmek` is allowed on the key, but an alias ARN is the wrong thing to hand over, since Anthropic rejects it.

*For the Claude admin.* You need the **Admin** role, and you sign in to the Claude Console through AWS. On the Data retention page, find **Encryption keys**. When that area is absent, choose **Organization** in the dropdown menu at the top. Click **Add key** and type a **Display name**. Under **KMS key ARN**, pick the key from the list, or click **Enter ARN manually** and paste the value you received, then click **Add**. A multi-Region key is refused just as an alias ARN is.

Teams that prefer automation can script both adding and attaching the key through API endpoints instead of using the Console.